A game studio's engineers often leave long Claude Code jobs running overnight on Linux build hosts, which they reach from Claude Desktop over SSH. Tomasz, the IT lead, plans to push a policy at 6 p.m. that switches laptops over to the programs he installed on those hosts. He assumes nothing happens until people restart the app the next morning.

That assumption can cost the team a night's work. The policy key is `sshHostProgramsPreinstalled`, which has Claude Desktop use a preinstalled remote server and Claude Code for SSH remote sessions. Turning it on or off interrupts running work, and Claude Desktop can apply it without a restart. Tomasz should tell users first and then deliver the change at a time when no work runs on the hosts, counting overnight runs as work. The same care applies if he later sets the key back to `false`.